**Q: What mechanism does Anthropic Sandbox Runtime use on Windows?**

On Windows, Anthropic Sandbox Runtime (`srt`) runs the sandboxed process under a dedicated local user account named `srt-sandbox`. Three controls accompany that account. One is a Windows Filtering Platform (WFP) egress fence, which limits outbound traffic and is keyed on the account's SID (security identifier). Another is a write-restricted token. The last is a set of explicit ACEs (access control entries) on the working tree. This differs from the other platforms, where the tool uses `sandbox-exec` on macOS and bubblewrap on Linux.